The `source` block of an Argo CD Application pins the Claude Enterprise MCP tunnel chart, and its form depends on the Argo CD version. Version 3.1 or later takes an `oci://` source with the verified digest:

```yaml
source:
  repoURL: oci://us-docker.pkg.dev/anthropic-public-registry/charts/tunnel
  path: .
  targetRevision: <chart-digest>
```

Before 3.1, the source uses a `chart` field, which accepts only a version. In that case, copy the verified chart to a registry that you control and that has immutable tags, then set the exact version.